Authentication keeps failing for a developer installing the Kubernetes connection between Claude and his school-timetable MCP server. The subject and scope on his identity rule look right, and he accepted the audience that the Console form suggested.

The audience is the likely culprit. The Helm chart for MCP tunnels on Claude Platform (research preview) defaults to `api.anthropic.com`, with no scheme. The Claude Console's form for a Workload Identity Federation rule suggests `https://api.anthropic.com`. Authentication fails unless the two strings match byte-for-byte.

Either side can change. He can set the rule's audience to `api.anthropic.com`, or he can keep the rule and set `api.wif.audience` in the chart's `values.yaml`:

```yaml
api:
  wif:
    audience: "https://api.anthropic.com"
```

One of the two changes is enough.